`sandbox.network.allowManagedDomainsOnly` tightens the domain list of the Claude Code sandbox, the isolation layer around shell commands that Claude runs. With the key set to `true` in managed settings (the administrator-deployed configuration), only the managed `allowedDomains` list counts, and any other host is refused without a prompt. Without it, `allowedDomains` just skips the approval prompt for listed hosts, so an engineer could approve a different host or add one in their own settings.

```json
{
  "sandbox": {
    "network": {
      "allowedDomains": ["git.internal.example.com", "registry.npmjs.org"],
      "allowManagedDomainsOnly": true
    }
  }
}
```